The text of a 400 error on a retry tells you which field to fix. With Claude Platform's beta client-side fallback, the SDK resends a refused request to another listed model using your original settings, and that model may reject one of them; `speed: "fast"` often triggers this. Find the fallback entry (the list item for that model) and override the named field there, either with a different value or with `null` to drop it.